A language-learning app asks for quizzes as schema-shaped JSON. The developer sized the output cap to just fit a typical quiz and treats every HTTP error as fatal. Both choices need another look before a move to Claude Opus 5.6.

With structured outputs or strict tool use (tools marked `strict: true`), a Claude Opus 5.6 response can consume more output tokens than it returns. The `max_tokens` parameter should allow roughly twice the expected output, thinking included. If quiz and thinking together usually come to about 2,000 tokens, a value near 4,000 fits. The parameter is spelled `maxTokens` in Java and PHP, and `MaxTokens` in C# and Go.

The error handling should change too. The Claude API can return 429 and 529 errors while it compiles a JSON output schema, so the app should retry requests that get either status.